`POST /v1/agents/{id}` updates a Claude Managed Agents agent field by field. Anything the request omits is preserved. Scalar fields that it supplies (`model`, `system`, `name`, `description`) are replaced with the new value. Array fields that it supplies (`tools`, `mcp_servers`, `skills`) are replaced wholesale, so the sent array takes the place of the stored one. This body replaces two scalars and keeps the rest:

```json
{"name": "Docs reviewer", "description": "Reviews documentation drafts"}
```